`sleep 60 until`, combined with `client.messages.batches.retrieve`, forms a one-line wait for a Message Batch in the Claude Ruby SDK. Ruby evaluates the condition by retrieving the batch and reading `processing_status`. While the status isn't the Symbol `:ended`, the script pauses for 60 seconds and then checks again. A batch can take up to 24 hours, so this line may block for a long time.

```ruby
sleep 60 until client.messages.batches.retrieve(batch.id).processing_status == :ended
```